An IP allowlist that is switched off can still be rewritten through the Claude Admin API (beta), and a stolen credential can do so from any address. Whatever is stored applies once someone turns the allowlist on, so review it first. For ongoing tracking, the Compliance API's Activity Feed records each range that a request adds or removes. A Claude Console organization without it has no record of who changed the list. A write can block the system that reads the feed, so alert when that system receives a 403.